Each demand letter's intake in Anthropic's claude-for-legal litigation-legal plugin gets its own folder, named with a slug made from title, counterparty and year-month. The file is saved as `~/.claude/plugins/config/claude-for-legal/litigation-legal/demand-letters/[slug]/intake.md`, and the same slug is passed to `/litigation-legal:demand-draft [slug]` once the user is ready to draft. Creating the slug, saving the file and pointing the user to that drafting command are the closing steps of the demand-intake skill.